The quick draft in the k12-lesson-differentiation skill (Anthropic's anthropics/k12-teacher-skills repository) has four parts. It opens with one line reading back the source lesson, standard and grade. Each tier (below, at and above grade level) then gets 2–3 bullets on what changes and why. The student work follows at a glance, showing each tier's actual tasks. One more line states what every tier shares, the essential question or core task, along with the regroup rule. Phases, tasks, tiers and sections are called what the final plan will call them.